**Q: Full tool list for Claude's Slack connector?**

The Slack connector's listing in the Claude marketplace on claude.com names 11 tools, shown here in the listing's order:

```
slack_send_message
slack_search_public_and_private
slack_search_users
slack_search_channels
slack_search_public
slack_read_channel
slack_read_thread
slack_create_canvas
slack_update_canvas
slack_read_canvas
slack_read_user_profile
```

All 11 names begin with the prefix `slack_`. Grouped by name, four of them are search tools, three deal with Slack canvases, three more read a channel, a thread, or a user profile, and one, `slack_send_message`, sends messages.